A bakery chain's engineer assumed that cancelling an installation credential would also undo whatever had been done with it. On a Claude Enterprise MCP tunnel it doesn't: revoking a setup token, the credential that can add or revoke a certificate authority (CA) on the tunnel, leaves any CA it added on the tunnel.

A check therefore follows, once for each setup token. The engineer prints the CA fingerprint of every install of the tunnel. Stopped installs count, and so do installs that share a cluster or host with another. The Owner then compares those fingerprints with the **Certificates** list on the tunnel's page in claude.ai, looking for any CA that nobody can account for.

If the bakery's tunnel never had a setup token created for it, none of these steps apply.